An analytics consultant is stuck on the few lines at the top of a company data guide that say what it covers and when it applies. The example generated by the `data-context-extractor` skill, in the `data` plugin of Anthropic's repository anthropics/knowledge-work-plugins, shows how those lines look. They are the frontmatter of `SKILL.md`, with two fields, `name` and `description`. For the fictional ShopCo:

```markdown
---
name: shopco-data-analyst
description: "ShopCo data analysis skill for Snowflake. Provides context for querying e-commerce data including customer, order, and product analytics. Use when analyzing ShopCo data for: (1) Revenue and order metrics, (2) Customer behavior and retention, (3) Product performance, or any data questions requiring ShopCo-specific context."
---
```

The description does three jobs. It names the company and the warehouse, says what context the skill provides, and lists numbered "Use when" triggers. The example file calls this a triggering description.